**Migration note: retiring a homemade timer in favor of a scheduled deployment**

Our team has been starting Claude Managed Agents sessions from a timer on one of our own servers. That job moves to a scheduled deployment, the Managed Agents feature that lets an agent start its own sessions on a cron schedule, with nobody launching them. A session is one stretch of work by the agent.

Deployments are created and managed, and their run history inspected, through the Deployments API within the Claude API. The feature is in beta under the header `managed-agents-2026-04-01`. The replacement call in the Python SDK looks like this:

```python
deployment = client.beta.deployments.create(
    name="Morning backlog summary",
    agent=agent.id,
    environment_id=environment.id,
    initial_events=[
        {
            "type": "user.message",
            "content": [{"type": "text", "text": "Summarize the open backlog."}],
        },
    ],
    schedule={
        "type": "cron",
        "expression": "0 9 * * 1",
        "timezone": "America/New_York",
    },
)
```

Four things have to be supplied: the agent configuration, the environment configuration, a `schedule`, and one or more initial events. An initial event is either a `user.message`, as above, or a `user.define_outcome`.

Two differences from the old timer affect planning:

1. **Start times vary.** The platform spreads load by adding jitter, a small shift in when a run executes. The shift can reach 15 percent of the gap between runs, with a floor of 5 seconds and a ceiling of 9 minutes. Anything downstream that expects the summary at 9:00 sharp needs slack.
2. **There is a count limit.** An organization can have at most 1,000 scheduled deployments. If the migration ever approaches that number, Anthropic support is the place to ask for more.